**Does a Managed Agents transcript disappear on its own after the GitHub job ends? And does ZDR cover this feature?**

The transcript stays until you delete it. Sessions in Claude Managed Agents are stateful resources, and their transcripts persist until the developer removes them.

GitHub access in Claude Managed Agents is not eligible for zero data retention (ZDR). There is one exception: self-hosted Managed Agents under Legacy ZDR. This data-handling status applies to the `/v1/agents`, `/v1/sessions` and `/v1/environments` endpoints, which cover the agent definition, the session that mounts the repository, and the environment. The feature is in beta on every model and requires the `managed-agents-2026-04-01` header.